A financial plan with many accounts, multiple tax considerations and variables that depend on each other calls for a long analysis. Claude Opus 5.5 can carry out that longer work without running into context limits, because it models different scenarios in parallel and combines the results afterward. The parallel modeling is done by sub-agents that Claude spins up for the task.